**Our MCP status tool waits up to five minutes after a release before it answers. Will Claude Code wait that long?**

Not with the default. Claude Code gives an HTTP MCP server 60 seconds to start responding, so a tool that slow needs a longer `timeout` on the server's entry in `.mcp.json`. The value is in milliseconds. For a status tool that waits up to five minutes, ten minutes is the setting the AI-native SDLC playbook uses:

```json
"timeout": 600000
```

Keep in mind that this limit also covers the server's other tools. If `release` or `rollback` can take longer than ten minutes, raise the number accordingly.